Early versions of a tabletop game-master bot rewrote old player turns to tidy them up. Those sessions ran on Claude Opus 5, and the developer fears that each one will fail once it moves to Claude Fable 5.1.

The worry concerns the prefix check in the Claude API's preserved thinking, which asks whether the conversation before a replayed `thinking` block is unchanged. A block from an older model such as Claude Opus 5 carries no conversation record for Claude Fable 5.1 to compare against. Editing something ahead of that block therefore leaves it valid.

After migration, a session can break only on the turns that Claude Fable 5.1 itself produces. The old tidied turns need no repair, and the developer's attention belongs on edits that land before a block written by Claude Fable 5.1.